PR Steward, Claude Code's agent for GitHub pull requests, can be adjusted at three scopes:

- One pull request that you opened: start a comment on it with `@claude`.
- Every pull request that you open: use your settings on claude.ai, where you can turn it off or limit it, choose what it works on, or enter instructions.
- Everyone's pull requests in a repository: save a file at `.claude/skills/steward/SKILL.md` in that repository.